**CrowdSec skill for Claude: lifecycle coverage**

The CrowdSec skill for Claude covers the full operational lifecycle of the CrowdSec Security Engine. Its listing in the Claude marketplace names these areas:

- installation and upgrades
- hub collection management
- bouncer deployment
- WAF/AppSec setup
- Console enrollment
- LAPI/CAPI connectivity
- fail2ban migration

The `cscli` tool is also named among the things that the skill covers.